**Q: Where do approvals and budget requests go in a Claude API cost-optimization report? I had them up top.**

They go last. The section order and the table's required columns are fixed, while the rest is flexible:

1. Scope, quality bar, baseline, platform, and pages fetched with dates
2. Token profile
3. Ranked shortlist of levers (ways to cut spend)
4. Proposed changes
5. Levers skipped, and why
6. Next step or approvals needed

Your request fits in the sixth section, which holds one of three things: an ask for measurement budget, an eval prerequisite, or the statement "no changes recommended". The top of the report is reserved for the starting assumptions, including the date on which each reference page was fetched.